**Offboarding (Red Team Access and Specialized Access)**

Offboarding is the requirement in Anthropic's Cyber Verification Program that sets how fast a customer must take away access from people who no longer do the approved work. At Red Team Access and Specialized Access, departed or reassigned Approved Users must be removed from the Granted Workspace, the workspace the grant covers, within 3 business days. Their workload identities must be removed in the same period.